Both `auth` and `agent_token_header`, the MCP server entry fields that send an agent's signed identity token in self-hosted Claude Managed Agents, keep the token from the model and from the worker that runs shell and file tools. A token repeated in an MCP answer becomes `[agent token removed]`. Only a simple echo is caught, such as one in a tool's error message. A token split up or encoded differently in a tool result is read by the model and by anyone who can read the session's events, the worker included. Vault secrets are not removed from tool results, even for a simple echo.